**Q: Some policy lines are judgment calls, like "must not depict anyone who appears to be under 25". No schema field says that. How does the Claude Cookbook moderation pipeline cope?**

The policy compiler in "Content policy enforcement with Claude" manufactures a field, which the guide calls an LLM assertion. For a clause that can't reduce to comparisons over extractable facts, it adds a `derived_fields` entry with `type` `["boolean", "null"]`, a `judge` instruction phrased as a precise yes/no question, and `source_policy` pointing to the clause. This one comes from the synthetic ad policy:

```json
"derived_fields": {
  "depicted_person_apparent_under_25": {
    "type": ["boolean", "null"],
    "judge": "True if any person depicted appears to be under 25. Null if no people or indeterminate.",
    "source_policy": "1.1"
  }
}
```

Rules then reference the new field like any other.